# Four misconceptions about federated token permissions on Claude Platform

Workload Identity Federation (WIF) exchanges a JWT from your identity provider for a short-lived Anthropic access token. Each exchange is governed by a federation rule, which carries an `oauth_scope` and targets a service account with an `organization_role`. These beliefs about the two settings are wrong.

**"An admin service account produces admin tokens."** It does not. When a rule scoped to `workspace:developer` targets an account with `organization_role=admin`, the token reaches the Claude API in the rule's workspace only and has no Admin API access. Full Admin API access, apart from a few requests, requires an `org:admin` rule on an `admin` account.

**"The broader of the two settings wins."** Effective permissions are the intersection of the rule's scope and the account's role. The scope acts as a ceiling, so the minted token can never exceed it, however broad the role is.

**"The role doesn't matter if the scope is the ceiling."** The role, which is either `developer` or `admin`, determines which scopes a rule is allowed to grant. A rule granting `org:admin` must target a service account with the `admin` role. The same requirement applies to a rule granting `flagged_messages:read`, the scope for reading a flagged message through the Safety Cases API.

**"Once the token exchange succeeds, every endpoint is reachable."** A successful exchange yields a token limited to the scope of the matched rule. A request to an endpoint outside that scope returns HTTP 403. The `scope` field in the response from `POST /v1/oauth/token` reports which scope was granted, which makes it the value to compare against the endpoint that was refused.